**Four beliefs about `ant` OAuth tokens, corrected**

The `ant` CLI for the Claude API signs in through OAuth and stores the result on a profile. A scope is a permission that the token carries.

*"I changed the `scope` key, so my token changed."* It hasn't yet. `scope` is a valid key for `ant profile set`, but the edit takes effect only after a fresh `ant auth login`. The scope set requested at login (`--scope`) persists on the profile and rides on every token the profile mints. Run `ant auth status` to see what the active token really carries.

*"An ordinary login covers organization administration."* Those endpoints use `org:admin`, a privileged scope outside the default set. It has to be requested, and the request alone doesn't secure it: the server grants a privileged scope only if your role has it.

*"`--scope "org:admin"` is my usual login plus admin rights."* That flag replaces the usual scopes and asks for `org:admin` alone, which can't call Claude. The additive option is `--admin`, available in `ant` 1.39.0 or later. It extends the scopes that the login already requests, so other commands go on working. The exception is a profile that already stores `org:admin` alone.

*"If the Python SDK accepts my token, curl sends an identical request."* The Python and TypeScript SDKs add a header of their own when they use an OAuth or federation token. If a raw HTTP call with the token answers 401, try sending it yourself:

```sh
-H "anthropic-beta: oauth-2025-04-20"
```